A trial statistician is handed a draft study plan and asks where the code behind the participant count can be found, and whether any tests come with it.

The clinical-trial-protocol-skill in Anthropic's life-sciences repository keeps its utility scripts in a `scripts/` directory, which holds two Python files:

```
scripts/
├── sample_size_calculator.py        # Statistical power analysis
└── test_sample_size_calculator.py   # Unit tests for the calculator
```

The first, `sample_size_calculator.py`, does statistical power analysis. The second, `test_sample_size_calculator.py`, contains the unit tests for that calculator. He can read the calculator to see how the analysis is coded and the test file to see what is checked. The skill's Python dependencies for sample size calculations, scipy >= 1.11.0 and numpy >= 1.24.0, are installed with `pip install -r requirements.txt`.